**Study sheet: paired hook events in Claude Code**

Claude Code runs hooks, which are user-defined handlers, when lifecycle events fire. Some events come in pairs that mark two ends of one activity, and the naming pattern differs from pair to pair.

**Context compaction uses Pre and Post.** The event before compaction is `PreCompact`. The event after compaction completes is `PostCompact`.

**Subagents use Start and Stop.** Spawning a subagent fires `SubagentStart`, and the subagent finishing fires `SubagentStop`. A related event without a partner is `TeammateIdle`, which belongs to agent teams and fires just before a teammate goes idle.

**Tasks use Created and Completed.** Creating a task via `TaskCreate` fires `TaskCreated`. Marking a task as completed fires `TaskCompleted`. Despite the past-tense names, each one fires while the action is under way: the task is being created, or is being marked as completed.

**MCP elicitation uses a request and a result.** An elicitation is an MCP server's request for user input during a tool call, and it fires `Elicitation`. The user's answer leads to `ElicitationResult`, which fires in the gap after the user responds and before the server receives the response.

Check yourself:

1. Which event fires after the user has replied to an MCP server but before the server has the reply? `ElicitationResult`.
2. Which event comes ahead of compaction? `PreCompact`.
3. Which event signals that a subagent has finished? `SubagentStop`.